**Hooks that run twice, and failed tool calls that stay failed**

A hook may run twice in Claude Code if its server restarts or the server's connection keeps dropping, because release 2.1.354 (December 21, 2026) replaced blocking with a retry for `mcp_tool` hooks. Blocking when the retry fails is requested with `"onFailure": "block"`. The release also stopped rewritten output from turning a failed tool call into a success: the call remains an error. That rule applied to managed `PostToolUse` hooks.